**Self-test: planning Claude API spending for a small translation agency**

A three-person agency wants to translate 2,000 product manuals with Claude Sonnet 5.6 through the Claude API. Every request repeats the same long terminology guide, and the client needs the results by the end of the month. The agency has just opened a standard account. Answer each question before reading the solution.

**1. How much free usage does the new account provide for testing?**

None. Creating a Claude API account grants no free credits, and there is no free tier, so the agency cannot count on signup alone to cover its test requests.

**2. The owner reads about prompt caching and the Batch API and asks which one to pick. What is the answer?**

Use both. Prompt caching lowers the cost of repeated context, which here is the terminology guide. The Batch API discounts work that is not time-sensitive, which describes a job with a month-end deadline. The discounts can be applied together, and the combination costs significantly less than standard API calls.

**3. The bookkeeper would like to be invoiced. Is that how a standard account pays?**

Standard accounts pay with major credit cards. Invoicing and other payment methods are arrangements available to enterprise customers, so the agency should expect to use a card.

**4. Halfway through the job, the company card is reissued with a new number. Where is it updated?**

The agency signs in to the Claude Console and opens the Billing page, `platform.claude.com/spending/billing`, which is where an account's payment methods are managed.